Within 2 minutes of expiry, or after it, an access token stored by `ant auth login` can be replaced while your Ruby application stays up. The Anthropic Ruby SDK will read the replacement the next time it calls the Claude API. The command that renews and saves the token is:

```bash
ant auth print-credentials --access-token > /dev/null
```

Keep the `> /dev/null` part, which stops the token from appearing in the terminal or in logs. Should the command warn that renewal didn't succeed, repeat the `ant auth login` sign-in.